An operations analyst reviewing logs sees Zoom stream addresses such as `wss://rtms-sjc1.zoom.us/...` and wants to know where in the world each server sits. Zoom RTMS server URLs contain airport or region codes, and the Zoom plugin's RTMS webhooks reference, in Anthropic's knowledge-work-plugins repository, lists five of them:

| Code | Location |
|---|---|
| `sjc` | San Jose, California |
| `iad` | Washington DC |
| `sin` | Singapore |
| `fra` | Frankfurt, Germany |
| `syd` | Sydney, Australia |

The hostname `rtms-sjc1.zoom.us` contains `sjc`, so that stream is served from San Jose, California. An address with `iad` points to Washington DC, `sin` to Singapore, `fra` to Frankfurt and `syd` to Sydney. The analyst finds these URLs in the `server_urls` field of the RTMS start events.